Which resources can be handled as code depends on where Claude is accessed. A team on Claude Managed Agents on Amazon Bedrock could manage three kinds as of December 3, 2026: memories, memory stores, and agents. A team on Claude Models on Google Cloud (Anthropic managed) or Claude Platform on AWS could manage many of the supported resources, such as those drawn from organization and Managed Agents resource types. In every case the tool was the Claude Platform Terraform provider, launched in beta that day.